`DELETE /v1/organizations/rbac_groups/{rbac_group_id}/members/{user_id}`, the Admin API endpoint that removes a member from a Claude Enterprise group, returns 404 if the user is not a member of that group. It returns 400 for `scim` groups. Those groups are provisioned by the enterprise's identity provider, and their membership is managed in the identity provider instead of through this API.